Three secrets sit in a developer's notes at a subtitle-translation agency: a Linear token, a key for a terminology lookup service, and a token for the GitHub repository of subtitle files. It is unclear whether they all go in the same place.

Claude Managed Agents treats them as three kinds of credential, collected at session setup once the agent config is settled:

- The Linear MCP server needs a vault credential. Use an existing vault or make one with `vaults.create()`, then call `vaults.credentials.create()` for each MCP server the agent declares.
- The terminology service key becomes an `environment_variable` credential, the type meant for API keys the job uses. It is substituted at egress, and the sandbox sees a placeholder.
- The `github_repository` mount takes an `authorization_token`, and every additional repo mount needs its own.

Credentials are write-only.